`transcripts_storage` gets the same value as `safeguards_storage` when you create a customer-linked Enterprise Frontier Safeguards (EFS) workspace with the Claude Platform Admin API. That value is the customer's Amazon S3 or Google Cloud Storage bucket that you registered earlier. The SDKs spell the two fields differently:

| API field | Java and PHP | C# and Go |
| --- | --- | --- |
| `safeguards_storage` | `safeguardsStorage` | `SafeguardsStorage` |
| `transcripts_storage` | `transcriptsStorage` | `TranscriptsStorage` |

Send the request with a credential that can attach storage.